**Custom items found regardless of .gitignore, plus an SDK budget flag**

Custom slash commands, subagents and output styles have been discovered without regard to .gitignore since Claude Code 2.0.28; the changelog says their discovery "no longer respects .gitignore". SDK users received a new command-line option in that release as well. The entry, listed under "SDK", gives the flag's name as `--max-budget-usd`.